**MCP Tasks on Claude Managed Agents: what it is**

Anthropic announced on December 9, 2026 that MCP Tasks had become available in beta on Claude Managed Agents. The feature concerns calls that an agent makes to an MCP server and that take a long time to complete. With it, the server can run such a call as an MCP Task, which is a background job lasting up to 24 hours.

The defining property of an MCP Task is that the agent is not stopped by it. During the job, the agent goes on with its work and continues to answer the messages that the user sends. The sequence has three stages. First, the MCP server runs the long call as a Task. Second, the Task proceeds in the background, for no more than 24 hours, while the agent and the user carry on. Third, the Task finishes and its result is returned to the agent.

Background execution carries a cost. Claude Managed Agents bills session runtime for the whole time that an MCP Task is running, so a Task that lasts longer produces more billed runtime than one that ends quickly.

The behavior also depends on the server at the other end. MCP Tasks on Claude Managed Agents works with MCP servers that support two things together: the MCP Tasks extension and protocol version 2026-07-28.